# Troubleshooting: an RBAC Group rename fails in the Claude API

**Symptom.** A call to the Claude API's Update RBAC Group endpoint, `POST /v1/organizations/rbac_groups/{rbac_group_id}`, does not return a 200 response with the renamed role-based access control group.

**Read the error code first.** The endpoint-specific code sits in the response body at `error.details.error_code`. The one code listed for Update RBAC Group is `sandbox_egress_restricted`, which comes with HTTP status 403. A failed call can also be one of the Claude API's general HTTP errors, which any method may return, so look at the body as well as the status line.

**Is the organization on Claude Enterprise?** No other kind of organization has access to the RBAC Groups API. If yours is not a Claude Enterprise organization, editing the request will not make the endpoint available.

**Did an identity provider create the group?** Look at the group's `source_type`. A value of `"scim"` means that an identity provider provisioned it, and the API refuses to modify groups of that kind. A rename counts as a modification, so this endpoint cannot perform it.

**Is the body valid?** Update RBAC Group defines one body parameter, `name`, an optional string or null. When it is a string, its length must fall between 1 and 255. An empty string falls below the minimum, and a very long generated label can exceed the maximum.

**A duplicate name is not the cause.** The API does not enforce unique group names, so a clash with another group's name can be crossed off the list.